**I'm new to this and was looking through the tool names in Claude's Pennylane connector. Which ones are the "list" tools?**

Eight of the tools in the Pennylane connector for Claude have names that start with "list": `list_accounts`, `list_customer_invoices`, `list_customer_payments`, `list_customers`, `list_ledger_entry_lines`, `list_products`, `list_supplier_invoices` and `list_supplier_payments`. They sit alongside 16 tools beginning with "get", such as `get_customer_invoice` and `get_supplier_payment`, for a total of 24. Like the rest of the connector, they work with read-only access to the Pennylane accounting platform, restricted to data the signed-in user can already see.